**A refusal's three effects on the primary thread**

A refusal on the primary thread of a Claude Managed Agents (beta) session with async tools has three effects. First, new calls from scripts fail with no event until the agent gives a response that isn't a refusal. Second, scripts stay open, and the agent can read your next message before they end. Third, the report depends on an idle event, the only event that reports a refusal. Nothing reports it while a script works, and if the agent reads a message first, no event ever does.